Automating the administration of a Claude Enterprise organization, where people use Claude apps like claude.ai, raises two separate needs. Reading records for an audit is the purpose of the Compliance API. Managing the organization through APIs calls for a key whose scopes cover those APIs, and that key is an Enterprise Admin API key.